To let clients reuse a result for five minutes, an MCP server sends the number 300000, since the value counts milliseconds from when the client receives the response and the client SHOULD treat the result as fresh that long. To signal that a result is stale on arrival, the server sends `0`, and the client MAY then fetch again on every use. Servers MUST never send a negative number. In the 2026-07-28 Model Context Protocol specification, the field carrying this number is `ttlMs`.